Two questions come up once Claude answers mentions inside Slack threads: how is it configured in each channel and workspace, and what is it able to access there? Claude's role as a Slack teammate is called Claude Tag. Both questions can be handled from code, the first by auditing or changing settings and the second by controlling access. Claude Enterprise organizations do this through the Claude Tag API, currently a beta.